> Our approver sometimes goes to lunch mid-prompt. The event loop just waits on her, then runs the tool. What can go wrong?

If your Claude Managed Agents (beta) loop handles one call at a time, expect two problems.

The first is delay. Every other tool call waits behind the open approval, including calls from the other threads of a workflow run, where many agents can work at once.

The second is staleness. The call may close while she is away, for example after an interrupt or when the server archives the thread that made it. A serial loop reads no events during the wait, so when she approves, it runs the tool anyway, for a call that is no longer open. A late result can also be refused, which Python surfaces as `anthropic.BadRequestError`.